**Quick one: same matching rules for a web tool's domain list and the environment's `allowed_hosts`?**

No. In Claude Managed Agents (beta header `managed-agents-2026-04-01`), an entry in a `web_search` or `web_fetch` domain list includes its subdomains. An `allowed_hosts` entry, which a cloud environment with `limited` networking applies to those tools, names a single exact host unless it begins with `*.`. Take the tool entry `docs.example.com`:

| `allowed_hosts` | Tool entry within it? |
| --- | --- |
| `["example.com"]` | No |
| `["docs.example.com"]` | Yes |
| `["*.example.com"]` | Yes |

The first row matters in practice, because session creation returns a 400 error when an enabled web tool's `allowed_domains` entry is not within `allowed_hosts`.